**Am I right that formatting and hover info aren't part of the PHP LSP plugin, so I'd have to add them separately?**

No, both are included. The PHP LSP plugin for Claude Code provides four things out of the box, according to its Claude marketplace listing: hover information, code formatting, syntax highlighting and advanced type support. These sit alongside its other features for `.php` files, such as code completion and go to definition. The one prerequisite that the listing states is Intelephense, the PHP language server that the plugin integrates into Claude Code. It needs a global install with `npm install -g intelephense`.